**How `modelPricing` is built in Claude Code**

Claude Code normally reports spend at list price. An organization with contracted rates can change those figures through `modelPricing`, a key that Claude Code v2.1.242 or later reads from managed settings and ignores in user, project, and local settings. The key has two fields, `multiplier` and `overrides`, which can be set alone or together.

`multiplier` is a number greater than 0 and at most 10. It scales every cost that Claude Code computes, including costs for models that no `overrides` row covers. A value below 1 is a discount, and a value above 1 is a markup, which needs v2.1.271 or later.

`overrides` maps a model ID to a rate object. The object holds `input`, `output`, `cacheRead`, `cacheWrite5m`, and `cacheWrite1h`, each stated in USD per million tokens and each between 0 and 10000. A row needs all five rates, with one exception: the legacy `cacheWrite` field stands in for whichever cache write rate is missing. Versions before v2.1.334 require `cacheWrite`.

```json
{
  "modelPricing": {
    "multiplier": 0.85,
    "overrides": {
      "claude-sonnet-4-6": {
        "input": 2.4,
        "output": 12,
        "cacheRead": 0.24,
        "cacheWrite": 3
      }
    }
  }
}
```

In this example of contracted rates for Sonnet 4.6, `cacheWrite` supplies both cache write rates. Claude Code takes the row's numbers exactly as written and adds neither the fast-mode surcharge nor the US-only-inference rate. It then applies the `multiplier` on top of the row, so input is reported at 2.4 × 0.85 = $2.04 per million tokens and output at 12 × 0.85 = $10.20.